# Four false assumptions about moving to Claude Sonnet 5.6

Teams migrating Messages API code to Claude Sonnet 5.6 can be misled by beliefs that sound reasonable.

**"Our history-editing code passes every test, so it is safe."** Claude Sonnet 5.6 runs a prefix check: when a `thinking` block is sent back, the system prompt, tools and earlier messages must be unchanged, or by default the request gets a 400 error. Claude Sonnet 5, Sonnet 4.6, Sonnet 4.5, Sonnet 4 and Haiku 4.5 don't run that check at all. Claude Sonnet 5.5 and Haiku 5.5 might accept a request that Sonnet 5.6 refuses. Green tests on any of these models prove nothing here, so make conversations append-only before switching.

**"A batch is a convenient way to test the new model."** For the prefix check it is the wrong tool. A batch item that fails the check returns no error by default, and the API can drop the thinking blocks that failed. Run this test on Claude Sonnet 5.6 outside a batch.

**"Our `budget_tokens` value translates to a particular effort level."** Claude Sonnet 5.6 rejects thinking budgets, and no fixed mapping leads from a budget to `output_config.effort`. Begin at `medium` and try two or three of `low`, `medium`, `high`, `xhigh` and `max`.

**"Thinking is always on, so we will see the thinking text."** By default a Claude Sonnet 5.6 `thinking` block holds a signature and no text, which hides both the reasoning and the progress updates written between tool calls. Claude Sonnet 4.6, Sonnet 4.5, Sonnet 4 and Haiku 4.5 default to `"summarized"`, so code coming from them has to set `display` to `"summarized"` in the thinking configuration to keep receiving that text.